CLAUDE.md is a special file used by Claude Code to hold a summary of what Claude knows about a project. Claude Code includes this file as context automatically in all future conversations. As a result, the important project details written in CLAUDE.md stay available to Claude from one conversation to the next. The `/init` command, which scans the codebase, is what generates the file.